An app for community orchestras takes photos of full conductor's scores and answers questions such as which instruments enter at a given bar. Its developer gave Claude Fable 5.1 a home-made function that cuts a rectangle out of the page and returns it at its original small size.

The function does half the job. An image-cropping tool for Claude Fable 5.1 should return the chosen region both cropped and enlarged, so the developer adds an upscaling step before sending the piece back. With a cropped and enlarged region, the model can examine particular details, here the tiny markings on one staff, in more depth. Such a tool also scales test-time compute, the computation spent while answering, with image tokens. This suits Claude Fable 5.1, which works best on complex visuals when it can analyze, crop, and verify repeatedly. The crop tool recipe at https://platform.claude.com/cookbook/multimodal-crop-tool has a working definition.